An unattended Claude Code session on Farah's research server is waiting for her plan's usage limit to reset. She suspects the limit could be lifted ahead of time, and she keeps restarting the session by hand to find out.

Claude Code v2.1.305 or later can check for her. `CLAUDE_CODE_RETRY_WATCHDOG_USAGE_LIMIT_RECHECK_MS` sets the minimum interval, in milliseconds, between checks of whether the usage limit was already lifted. It works while a request waits for that limit with `CLAUDE_CODE_RETRY_WATCHDOG` set. As soon as a check finds the limit lifted, the request goes out.

```bash
export CLAUDE_CODE_RETRY_WATCHDOG=1
export CLAUDE_CODE_RETRY_WATCHDOG_USAGE_LIMIT_RECHECK_MS=300000
```

That example spaces the checks at least five minutes apart. The value must be plain digits from `60000` to `10800000`. When the variable is unset or outside that range, no checks are made, and Claude Code also skips the checks in some cases.